`CLAUDE_CODE_USE_MANTLE` is the Claude Code environment variable for Amazon Bedrock powered by Mantle. Support for that platform was added in Claude Code 2.1.94, which was released on April 7, 2026, and it was enabled by giving the variable the value `1`:

```
CLAUDE_CODE_USE_MANTLE=1
```